**What does the Zoom plugin's webhooks skill say about event subscriptions, and why would I want them?**

The partner-built Zoom plugin in Anthropic's knowledge-work-plugins GitHub repository has a webhooks skill, and that skill includes a subscriptions reference at `partner-built/zoom-plugin/skills/webhooks/references/subscriptions.md`. It explains how to configure Zoom webhook event subscriptions, which means subscribing to Zoom events so that real-time notifications arrive at an endpoint you run.

It names four uses. One is real-time meeting tracking, covering meetings that start, meetings that end and participant changes. Another is automated recording processing pipelines. The third is user lifecycle management. The last is skill chaining, which combines REST API calls with event-driven workflows.